**Q: New to MCP here. Do notifications need a metadata block, and what does it hold?**

The type makes it optional. In the Model Context Protocol (MCP) 2026-07-28 schema, `NotificationParams` holds the params common to any notification, and its `_meta` field is of type `NotificationMetaObject`:

```ts
interface NotificationParams {
  _meta?: NotificationMetaObject;
}

interface NotificationMetaObject {
  "io.modelcontextprotocol/subscriptionId"?: RequestId;
  [key: string]: unknown;
}
```

`NotificationMetaObject` extends `MetaObject`, the general type for `_meta` contents, so every key naming rule from `MetaObject` carries over, including the reserved prefixes. It adds one notification-specific key, `"io.modelcontextprotocol/subscriptionId"`. That key is optional in the type because only some notifications carry it: servers MUST include it on notifications sent over a `subscriptions/listen` stream, and it is absent elsewhere.